Does a catering-quote estimator need an extra line before Claude will reason through head counts and portions? Its developer wrote the request for Claude Opus 5.6 without mentioning reasoning at all and worries that it is switched off.

It is already on. Adaptive thinking is the default on Claude Opus 5+ and Sonnet 5+, so a Claude API request to these models gets it in either of two ways: by passing `thinking: {type: "adaptive"}` or by omitting `thinking` entirely. This Python SDK call has adaptive thinking:

```python
with client.messages.stream(
    model="claude-opus-5-6",
    max_tokens=64000,
    messages=[{"role": "user", "content": "Estimate a buffet for 140 guests"}]
) as stream:
    for text in stream.text_stream:
        print(text, end="", flush=True)
```

Adding `thinking={"type": "adaptive"}` yields the same setting. If the estimator also runs on Opus 4.6 or Sonnet 4.6, it should pass that parameter explicitly, since the omit-it default covers Opus 5+ and Sonnet 5+.